Xcode 27 and an OS 27 release are both required by Claude for Foundation Models, the Swift package that offers Claude as a server-side language model in Apple's Foundation Models framework. The qualifying operating systems are iOS 27, macOS 27, visionOS 27 and watchOS 27. These are the releases whose Foundation Models framework supports server-side language models, an API that arrived with the OS 27 betas. All four systems, Xcode 27 and the package itself are in beta.